**Self-paced `/loop` in a Claude Code background session**

A self-paced `/loop` is one where Claude chooses the interval before each iteration. In a Claude Code background session, such a loop stops if its next wakeup comes due while the session's process isn't running, for example after a crash. When the process starts again, the transcript shows a notice that the wakeup won't fire. To continue, reply to the session and ask Claude to keep the loop running.